To learn why Claude Code's auto mode classifier denied a call, look at the end of the notice, where square brackets hold the name of what was matched, as in `bash blocked by auto mode · /permissions · Auto mode: [Data Exfiltration]`. The full wording can be looked up this way only for rules built into Claude Code. A broad policy name such as `[Unauthorized Access]` is only a category, and its wording isn't listed. For a built-in rule, drop the brackets and give the name to `claude auto-mode defaults --label`:

```bash
claude auto-mode defaults --label 'Git Destructive'
```